**My understanding is that a Compliance API key made at the top level in Claude's centralized management reaches all of our organizations, not just one. Correct?**

Yes. Under centralized management, a parent organization sits above a company's Claude Enterprise and eligible Claude Platform organizations. A Compliance API key created at that parent can read data in every organization beneath it. Deleting is tied to scope: a parent-level key that has the delete scope can also delete that data, again across every organization under the parent. For a company with three organizations under its parent, one such key reads data in all three, and with the delete scope it can delete data in all three.